**Worked Example: Sorting Feeds by How Ready They Are**

A lawyer is setting up the regulatory-legal plugin from Anthropic's claude-for-legal repository and reads through the source catalog of its reg-feed-watcher skill, the list of regulator feeds that can be watched. The URLs were verified as of May 2026. She sorts ten entries into four groups.

**RSS listed without a caveat.** The Texas Attorney General's news releases go here, at `https://www2.texasattorneygeneral.gov/feeds/feeds.php?feed=pr`. So do the UK ICO's feeds at `https://ico.org.uk/global/rss-feeds/`, which are separate for news, enforcement actions and blog. She adds the Council of Europe news page, offered as RSS and HTML, for treaties including the AI Framework Convention.

**RSS offered as an option.** The Washington Attorney General's page, `https://www.atg.wa.gov/news`, is where one subscribes to its separate feeds for news, AGO opinions and consumer alerts. The EDPS, the data protection authority (DPA) for EU institutions, is HTML with an RSS option.

**URL marked "verify".** Three entries need a check before use:

- `https://www.cnil.fr/en/rss.xml` is France's CNIL feed of DPA decisions, guidance and sanctions, which third-party indexes suggest exists.
- `https://www.fca.org.uk/news/rss.xml` belongs to the UK FCA, whose supported channel is email alerts and which historically offered RSS.
- `https://bills.parliament.uk/rss/publicbills.rss` is the UK Parliament Bills feed.

**No RSS listed.** Germany's federal DPA, the BfDI, is an HTML page with no public RSS located. The OECD AI Policy Observatory at `https://oecd.ai/en/` is HTML plus a newsletter, and the catalog rates it best for tracking non-EU, non-US AI rulemaking.